**From prototype to production: when Legacy ZDR starts to apply**

A feature built on Claude usually passes through several environments before it ships. In an organization that already has legacy zero data retention (Legacy ZDR), only some of them are inside the arrangement, under which Anthropic does not store prompts or responses at rest after returning the API response, except where needed to comply with law or combat misuse.

**Stage 1: sketching in a personal account.** A developer drafts prompt ideas on a Claude Pro plan. Claude Free, Pro, Max and Ultra are consumer products, and Legacy ZDR covers none of them. The exclusion is the same in the web, desktop and mobile apps, and in Claude Code used on one of those plans.

**Stage 2: tuning in the playground.** The developer moves to the Claude Console and refines the prompt in playground. This stage is also outside the arrangement, because Legacy ZDR excludes any usage in the Claude Console.

**Stage 3: calling the API from code.** The service now sends requests to the Claude Messages API and the Token Counting API. Legacy ZDR applies to these endpoints for the features listed as eligible in Anthropic's feature eligibility table.

**Stage 4: adding a capability.** A later release enables code execution. The requests still go to `/v1/messages`, yet code execution is marked "No" in the eligibility table, so it is not covered. Repeat the lookup for every feature added after launch. The same table also lists which features of the Claude API (`api.anthropic.com`) HIPAA readiness covers.